A marathon organizer's results system retrieves files from Claude Platform. Sometimes the Java code must overwrite a copy on disk, and sometimes it must feed a stream that another component has opened. For now it loads the whole file into a byte array either way.

In the Anthropic Java SDK, a download returns a binary `HttpResponse`, and `response.body()` gives its content. Open the response in a try-with-resources block, with `params` identifying the file. To save to disk, replacing any existing file at `path`:

```java
try (HttpResponse response = client.files().download(params)) {
    Files.copy(response.body(), Paths.get(path), StandardCopyOption.REPLACE_EXISTING);
} catch (Exception e) {
    throw new RuntimeException(e);
}
```

To write to any `OutputStream`, use `transferTo`:

```java
try (HttpResponse response = client.files().download(params)) {
    response.body().transferTo(outputStream);
} catch (Exception e) {
    throw new RuntimeException(e);
}
```

Both forms read from the same `body()` method; only the destination differs.